**Retiring an agent without stopping its running sessions**

A team using the Claude Managed Agents beta may want no further sessions started from an old agent while sessions already underway carry on. One operation gives that result: it blocks new sessions from referencing the agent, leaves current sessions running, and freezes the configuration against edits. The step is irreversible, so the agent can't be returned to an editable state afterward. That operation is archiving the agent.